Tomás, a finance lead, keeps a long question about budget effects in a notes file and pastes it into the company's internal agent every week. He asks the developer whether there is a shorter way, and whether that shorter way could also teach the agent new tricks.

The agent is built with the Claude Agent SDK for Python, and custom slash commands answer his first request. A custom slash command is a predefined prompt template that a user triggers with shorthand such as `/budget-impact`. Behind the scenes, the shorthand expands into the full prompt, much as a keyboard shortcut stands in for a longer action. The developer stores the template as a markdown file in `.claude/commands/`.

His second hope is not met. Slash commands are a convenience for users and give the agent no new capabilities, so `/budget-impact` does what pasting the full prompt would do.